When a federation rule was made or changed, and by which actor, can be read from the rule object in the Claude API. Federation rules authorize external OIDC identities to obtain Anthropic OAuth access tokens. Creation is recorded in `created_at` with `created_by_actor_id`, modification in `updated_at` with `updated_by_actor_id`, and archiving in `archived_at` with `archived_by_actor_id`; times look like `2024-10-30T23:58:27.427722Z`. All six fields are part of the object returned by the beta Update Federation Rule endpoint, which needs an `org:admin` OAuth token rather than an Admin API key. Archived rules cannot be updated and return 400, so create a new rule instead.